**What are types like `ComputerKeyConfig` for in the Claude Messages API?**

They are config override objects, each tied to one action of the `computer` toolset, the API's group of mouse and keyboard actions. `ComputerKeyConfig` holds the config overrides for `key`, and `ComputerHoldKeyConfig` holds those for `hold_key`. Among the mouse actions, `ComputerLeftClickConfig` belongs to `left_click` and `ComputerLeftClickDragConfig` belongs to `left_click_drag`. These objects are distinct from the input types with similar names. For the `key` action, `ComputerKeyInput` describes the key or key combination to press in one call, `ComputerKeyToolUseBlock` is the tool use block that carries that input, and `ComputerKeyConfig` is the action's config overrides.